**What Claude can see when an MCP tool call fails**

Claude cannot look inside a tool on an MCP (Model Context Protocol) server, because the code that the tool executes is hidden from it. If a call to a tool such as `find_available_rooms` goes wrong, Claude cannot read the function to work out why. One piece of evidence does reach Claude, and it is the error message that the MCP server sends after the tool fails. A developer building the server should write that message knowing that Claude has nothing else to diagnose the problem with.